**Test results for the quiet-agent reminder**

The quiet-agent reminder, a beta turn-scoped system message that asks Claude for a short update after several silent tool-calling steps, was tested by Anthropic on Claude Opus 5.5. Two outcomes were reported. The proportion of coding tasks containing a long silent stretch dropped by roughly half, and there was no measurable change in cost. Both findings come from that model and from coding tasks.